Grace is building the Mac management profile that lets staff log in to Claude with Okta and reach Amazon Bedrock through the company proxy. In Claude Desktop on 3P (Claude Desktop 2.7032.0 or later), this approach is called identity provider sign-in. She turns it on by setting `inferenceCredentialKind` to `external-idp`. The equivalent in the in-app configuration window is setting **Credential kind** to **Identity provider sign-in (OIDC)**.

An example `.mobileconfig` payload for Okta:

```xml
<key>inferenceProvider</key>
<string>bedrock</string>
<key>inferenceBedrockRegion</key>
<string>us-west-2</string>
<key>inferenceBedrockBaseUrl</key>
<string>https://bedrock-proxy.example.corp</string>
<key>inferenceCredentialKind</key>
<string>external-idp</string>
<key>inferenceIdpOidc</key>
<string>{"issuer":"https://YOUR_ORG.okta.com","clientId":"YOUR_CLIENT_ID","redirectPort":53180}</string>
<key>inferenceModels</key>
<string>["us.anthropic.claude-sonnet-5"]</string>
```

Besides the credential kind, the payload selects the provider and region, points to the proxy, describes the Okta application and lists the model ID. Grace replaces the proxy URL, `YOUR_ORG` and `YOUR_CLIENT_ID` with her own values.